Production and staging clusters normally get registered with Anthropic separately when their workloads need Claude API access, and GitHub Actions gets a registration of its own. Each one records the `iss` value exactly as it appears in that provider's JWTs, such as `https://oidc.eks.us-west-2.amazonaws.com/id/EXAMPLE` or `https://token.actions.githubusercontent.com`, plus a JWKS source for the signature-verifying public keys. In Workload Identity Federation, such a registration is a federation issuer, with an ID of the form `fdis_...`.